On a Claude Desktop machine configured by hand for Claude for Government, an organization sign-in choice joins the claude.ai option after the bootstrap address (the URL of the agency's Claude for Government configuration endpoint) is entered and the administrator clicks **Apply Changes** followed by **Save & Restart**. That new choice reads **Sign in with your organization**. After approving in the browser and switching back to the app, the user sees the email address that signed in and should make sure it is their own before clicking **Continue**. The prompt showing the address is labeled **Continue as**.